**Briefing: The Travelers Approach to Its Anthropic Partnership**

*Subject.* This briefing covers Travelers' AI strategy as presented in Anthropic's customer case study "Deepening risk expertise through AI."

*What Travelers brings.* The case study says that over the past decade Travelers developed the competitive advantage of an innovation skill set. That know-how is now being applied to deploying AI across the business, both broadly and strategically.

*What Travelers says about partnering.* Two people speak for the company. Lefebvre said: "From the very beginning, we wanted to partner with leading AI organizations." Matt Gorman, Chief AI Officer at Travelers, described the present arrangement: "Our partnership with Anthropic is important to how we execute on AI at scale. We pair their leading assistants and models with Travelers' proprietary data and expertise to help drive our agenda across the enterprise." In Gorman's description, Anthropic contributes the assistants and models, while the proprietary data and expertise come from Travelers.

*Scale.* Claude assistants are in the hands of nearly 25,000 Travelers employees, according to the case study.

*Where AI is being applied.* One area is software development. Travelers is integrating AI throughout the software development lifecycle, the series of stages by which software is made and released, spanning discovery, design, build, test and deployment. Across the enterprise, Anthropic's account says, Claude supports faster prototyping and smarter analysis.